# Troubleshooting: my MCP App view isn't in Claude's side panel

A view is a rendered instance of your MCP App's UI in Claude on the web or in Claude Desktop. When it fails to reach the side panel next to the conversation, first work out how far it got. Open developer tools to read what the view logs.

| Symptom | Where to look |
| - | - |
| The view doesn't start, and `app.connect()` rejects | The `availableDisplayModes` list passed to the `App` constructor |
| The view runs, but `requestDisplayMode` rejects | The mode value passed to that call |
| The view runs inline with no error, despite `preferredDisplayMode` | The panel, the window, and the declared modes |

**`app.connect()` rejects.** Check for an invalid params error from `ui/initialize`. It occurs when `availableDisplayModes` contains a value that the MCP Apps SDK doesn't define, such as `sidebar`. Replace that value with `fullscreen`, which covers the side panel as well as full screen.

**`requestDisplayMode` rejects.** An undefined value such as `sidebar` produces an invalid params error here too. A request that Claude merely refuses behaves differently: the promise resolves, and the returned `mode` is the one the view already had.

**The view stays inline without an error.** Setting `preferredDisplayMode` to `fullscreen` on the `ui://` resource doesn't guarantee the move. Possible causes include the following:

* The panel can't open, for example because the window is narrow or this conversation has no side panel.
* A file, an artifact, or another connector's view is in the panel.
* The user closed the panel on one of your connector's views earlier in this conversation and hasn't since reloaded the page or opened one of your views with the expand button.
* `fullscreen` is missing from your `availableDisplayModes` list.